`forceHotReloadPrompt`, the `sec-default` option in Claude Code that asks before a session's dev-mods folder loads, remembers only a yes. The yes is kept in the plugin's `$.store` under the folder, or, on a cloud session's own machine, in a file beside the plugins' stores. It covers later edits and later mods in that folder. A resumed session keeps its id and so asks nothing, but a fork has an id of its own and therefore a folder that no yes covers.